A score of 3 from a judge says little until the reasoning is attached. Hillclimb eval reports (claude-api skill, state schema v2) store that reasoning per metric on the `RepResult`, the record of a single repetition, as a string under the metric's id in `explanation`. Measurements of the run itself, such as the default perf fields `cost_usd` or `tool_calls`, go in a different map whose values are numbers, called `perf`.

```ts
explanation?: { [metric_id]: string }
perf?:        { [perf_field_id]: number }
```